# Q&A for admins setting up end-customer ZDR on Claude Platform

Admins often raise these questions when their company prepares to offer zero data retention (ZDR) to its customers, known as end customers.

**How can I tell whether we have Legacy ZDR?**
Open the Data retention page in the Claude Console, at platform.claude.com/data-controls/retention, and look at the setting of a new workspace. Legacy ZDR is a prerequisite if you separate eligible end customers' traffic by workspace.

**Our organizations are linked in the Verification Portal. Am I allowed to accept the Platform Zero Data Retention terms?**
You must be an admin of each linked organization. The requirement doesn't apply to linked organizations on these platforms:

- Claude Platform on AWS
- Claude Models on Google Cloud (Anthropic managed)
- Microsoft Foundry

For any other linked organization, you need the admin role there too. The acceptance itself takes place once, in an organization on the Claude API.

**People who use our product never direct or prompt the model. Do we need the terms?**
Possibly not, but the answer comes from your Anthropic account team. The people in question are end users: those outside your company who use your product or service. Begin by classifying each offering in the product. If the account team confirms that all you have are non-promptable offerings, the terms aren't needed for those offerings.

**What else should a company with non-promptable offerings ask?**
Bring three questions to the account team: how the ZDR eligibility check applies to you, how you should separate traffic, and how many user profiles you need.